# Picking a worker entry point: `.run()`, `.handle_item()` or the CLI

A self-hosted environment in Claude Managed Agents needs a worker, the process on your infrastructure that takes work items from Anthropic's queue and executes tools. The primary path is the SDK class `EnvironmentWorker`, which wraps the poll, dispatch and tool-execute loop. Choose the entry point by asking what claims the work.

**One long-lived process should do everything.** Call `.run()`. It is the always-on loop: it claims items, and it continues until cancelled.

**You prefer a command to SDK code.** Run `ant beta:worker poll`, the CLI alternative.

**The item is claimed before your code starts.** Call `.handle_item()`, which is spelled `.handleItem()` or `.HandleItem()` in other SDKs. It services that one item without polling. You need no filter for non-session work items, since the method ignores and force-stops them.

A container under `ant beta:worker poll --on-work` is such a case, and there the method can be called with no arguments. IDs come from `ANTHROPIC_WORK_ID`, `ANTHROPIC_ENVIRONMENT_ID` and `ANTHROPIC_SESSION_ID`. For the key, the worker's own `environment_key` is tried first and `ANTHROPIC_ENVIRONMENT_KEY` second. The per-session secret comes from `ANTHROPIC_WORK_SECRET`.

**You want to claim one item and then handle it.** Do not look for `run_one()`, because `EnvironmentWorker` does not have it. Apart from `.run()`, claiming is done by the mid-level poller, and `.handle_item()` handles an item only once it is claimed.